Switching an organization's Claude Code managed settings mode and reordering its RBAC (role-based access control) Groups do not require two separate calls to the Claude API. One atomic write can do both, and it can also change only the mode or only the order. That write is a POST request to the `configuration` resource:

```
POST /v1/organizations/claude_code/managed_settings/configuration
```

The beta endpoint behind it is called Update Claude Code Managed Settings Configuration.